**`trustBootstrapDelivery` in profiles exported before 20.10192.0**

`trustBootstrapDelivery` controls whether Claude Desktop asks users to approve certain values from a bootstrap server. Before Claude Desktop 20.10192.0, a profile exported from the in-app configuration window left the key out when the setting was turned off. To have the app ask each user on devices where device management sets `bootstrapUrl`, an admin selects **Ask each user** in the **Trust bootstrap-delivered settings** menu, which exists in 20.10192.0 or later, and exports the profile again.